Porting Go code from Claude Platform on AWS or Anthropic-managed Google Cloud to Microsoft Foundry changes the constructor's shape. Those two beta clients are built with `anthropicaws.NewClient(ctx, cfg)` and `googlecloud.NewClient(ctx, cfg)`, but the Foundry one drops the context. Its settings can come from `ANTHROPIC_FOUNDRY_API_KEY` and `ANTHROPIC_FOUNDRY_RESOURCE`, or from a `foundry.ClientConfig` that has `Resource` plus either `APIKey` or `AzureADTokenProvider`, the field for Microsoft Entra ID. In the Anthropic Go SDK, the call is `foundry.NewClient(cfg)`, from `github.com/anthropics/anthropic-sdk-go/v2/foundry`.